Norwegian Bank Investment Management (NBIM), manager of Norway's sovereign wealth fund, saw its workflows transformed after deploying Claude, according to Anthropic's financial services guide to building autonomous AI agents. Analysts were able to analyze more companies, increase how often they analyzed them, and improve quality. The guide adds that adoption was organization-wide, with employees using Claude for everything from complex financial analysis to coding and personal productivity.